An escape-room designer's assistant announced that it had saved a new puzzle idea. Seconds later a watchdog on the host killed the worker process, and the next session had no trace of the idea.

The agent's report was true only for the local disk. In a self-hosted Claude Managed Agents (beta) sandbox, the `write` and `edit` tools change the downloaded copy of a memory store. The change reaches the store when the worker next syncs, or when the session goes idle if the worker is an SDK `EnvironmentWorker`.

Until that upload, two things can lose it. A killed worker runs no teardown. The final sync can take up to 60 seconds, and whatever is not uploaded by then is gone. The watchdog should stop the worker gracefully, since a graceful stop still uploads new and changed files.